**How to assemble the two tables in an alts brief**

These steps follow the alts-brief skill in Anthropic's Claude for Financial Advisors plugin, which instructs Claude on preparing an alternative-investments brief. A "read" is one pull of data from a connected platform.

1. **Check that positions came back.** If the read returned `NOTHING FOUND`, build no position table, real or illustrative. Write "no alts positions found for [client] in [platform]" and list what was searched, so the advisor can judge whether the search was at fault.
2. **Name rows only from supplied data.** iCapital may give just an internal product id. The id, an earlier brief and familiarity with the manager are all ruled out as grounds for guessing the fund name, manager or strategy, because a wrong name on a meeting document does more harm than a missing one.
3. **Look to Addepar, then the advisor.** With Addepar connected, use the fund name, strategy and vintage year it returns and attribute them to Addepar. Without it, label the row with the identifier given, say the name isn't available, and offer to take it from the advisor or an uploaded statement.
4. **Put performance in a second table.** This keeps the position table readable. Use one row per fund and one column each for IRR (internal rate of return), TVPI (total value to paid-in), DPI (distributions to paid-in) and RVPI (residual value to paid-in). An unfilled cell carries a missing-data marker, either "not available" or "— pending [source]".
5. **Add a line above that table.** It says the figures are the platform's own computations, as of the report date, and whether they are net or gross.
6. **Omit the second table when no fund has any of the four metrics.** Each fund's line under the position table then names all four, with the marker and the platform's reason.